When a request for a new Claude Code plugin leaves its purpose, triggering, scope or components ambiguous, one option is to guess and another is to ask. The plugin-dev toolkit's creation workflow chooses asking: Claude is directed to find every such ambiguity, put specific and concrete questions to the user rather than assume, and hold off on implementation until the answers arrive. This instruction belongs to the core principles of the `/plugin-dev:create-plugin` command in anthropics/claude-plugins-official.